Claude for Government, Anthropic's platform for federal and state agencies, has governance controls that are purpose-built for the public sector. Administrators can set configuration defaults, and they can allocate and control spending across departments. Security teams and authorizing officials get audit logs along with documentation that supports the agency's ATO (authority to operate) process.